**I'm about to set up a shared monthly budget for a group on Claude Enterprise. Am I right that I won't have to guess a starting figure from nothing?**

Yes. When you set up a pooled budget, Claude's term for one monthly amount shared by a group, setup suggests an amount based on that group's recent usage. The suggestion therefore reflects how much the group's members have been using Claude lately. Keep in mind when reviewing the figure that every request from a member counts against the pool as well as against that member's own limit.